An architecture firm's developer sorts archived cloud conversations into folders, one for each claude.ai project. Her validation accepts only IDs starting with `claude_proj_`, and it has begun rejecting records whose project ID looks different.

In the Compliance API for Claude Enterprise, a remote session's `claude_project_id` is the ID of the claude.ai project that the session belongs to. Two prefixes are valid: `claude_proj_`, and `chan_` in the new projects experience. Her check needs to accept both for records from `GET /v1/compliance/apps/sessions/remote`.

The field is `null` when the session is not in a project. It can also be `null` for a session that remains after its project in the new projects experience is deleted. Her folder for unassigned sessions may therefore hold some that once belonged to a project.